**What's the recommended pattern for appending a record to persistent dashboard data from an action in the claude-agent-sdk-demos email agent, including the very first run when nothing is stored yet?**

Follow the `add_expense` example action in the UI State and Components Specification for the email agent in `anthropics/claude-agent-sdk-demos`. It reads the UI state with `context.uiState.get`, and because that returns null when the state doesn't exist, it substitutes an empty initial object. It then modifies the object in memory and saves the whole thing with `context.uiState.set`. In this TypeScript excerpt, `context` is the handler's `ActionContext` and `expense` is the new record built from the params:

```typescript
const stateId = 'financial_dashboard';

let state = await context.uiState.get<FinancialDashboardState>(stateId);
if (!state) {
  state = { expenses: [], income: [], categories: {}, monthlyTotals: {} };
}

state.expenses.push(expense);

await context.uiState.set(stateId, state);
```